For three weeks the developer of a concert-ticketing agent has rewritten its system prompt. The agent, built on the Claude API, still calls the seat-search tool when it should call the refund tool, and long answers get cut off. She assumes the prompt is all that tuning can touch.

An eval hillclimb, the `/claude-api hillclimb` loop of scoring the app, reading failures and making a change, has a wider range. On the prompt side it can edit the system prompt, a specific skill or instruction file the agent reads, and tool descriptions. On the configuration side it can change the model and API parameters such as `effort`, `thinking` and `max_tokens`. It can also edit the agent loop or harness code itself.

The scope she agrees to up front defines each round's edits. She could name tool descriptions and `max_tokens`, or answer "all of the above".